**Q: I need a copyright sign and a trademark sign in a Word file that I'm generating with `docx`. What codes do I pass?**

Use `"00A9"` for © and `"2122"` for ™. The `docx-js.md` tutorial in the resume-generator demo of anthropics/claude-agent-sdk-demos lists seven symbol character codes: `"2022"` (•), `"00A9"` (©), `"00AE"` (®), `"2122"` (™), `"00B0"` (°), `"F070"` (✓) and `"F0FC"` (✗). Its example passes a code as the `char` of a `SymbolRun` in a Paragraph's `children`:

```javascript
new SymbolRun({ char: "00A9", font: "Arial" })   // Copyright ©
```

One caution applies to `"2022"`. Although it is the bullet character, the tutorial says never to build list bullets from unicode symbols and to use a numbering configuration with `LevelFormat.BULLET` for lists.